A ferry operator already buys cloud services from Amazon, Google and Microsoft. Its Go developer must say which of them can host a timetable assistant whose sailing-lookup function gets executed automatically, and whether the same holds for Managed Agents.

The SDK's tool runner, which runs tools when Claude calls them and manages the conversation, is listed for the Messages API alone on five platforms:

- Amazon Bedrock
- Amazon Bedrock (bedrock-runtime)
- Claude Models on Google Cloud (Anthropic managed)
- Claude Models on Google Cloud (Google managed)
- Microsoft Foundry

On each, the support is in beta and covers all models. None of the five has a Managed Agents entry for the tool runner. A Messages API timetable assistant can therefore use the Go tool runner on any of them. A Managed Agents design points to the Claude API or Claude Platform on AWS, which list both APIs in beta.